`tags`, `display_color`, `created_at` and `archived_at` are four fields in the example response of the Claude API's Get Workspace endpoint. `tags` is an object whose entries pair a key with a string value. `display_color` holds a hex color code, a `#` followed by hexadecimal digits. `created_at` and `archived_at` both hold timestamps written as strings. An excerpt:

```json
{
  "archived_at": "2024-11-01T23:59:27.427722Z",
  "created_at": "2024-10-30T23:58:27.427722Z",
  "display_color": "#6C5BB9",
  "tags": {
    "env": "prod",
    "team": "platform"
  }
}
```